**We cut off an agent's MCP access after our last backup. If we restore that backup during a rollback of self-hosted Claude Managed Agents, can I treat the agent as still cut off?**

No. On a release with workload authorization grants (WAG, the beta feature that gets each agent an OAuth access token), repeat each deletion that you made after the backup, and stop the agent's access again.

Stopping access takes four steps. Remove the MCP server's entries and toolsets from the agent and from each subagent that any of its versions lists. Have the authorization server refuse them and revoke their tokens. Restart your servers. Finally, revoke any other vault credential for that MCP server where it was issued.